A real estate agency's listing descriptions come out fine on the first try, yet a contractor proposes adding a second AI to critique and revise each one. The owner wants grounds for deciding. Anthropic's "Building Effective AI Agents" guide names that generate-and-critique loop the evaluator-optimizer workflow and lists when to avoid it. The cases include: first-attempt quality already meets requirements; evaluation criteria are subjective or unclear; time and cost constraints outweigh quality improvements; deterministic solutions exist; the evaluator lacks the domain expertise to give meaningful feedback; or performance degradation outweighs the benefits. The agency's listings fall under the first case. If nobody can say precisely what makes one description better than another, the second case applies too, and the guide's advice is to skip the loop.